# The collector address in Claude for M365

Claude for M365, the set of Claude add-ins for Excel, PowerPoint, Word, and Outlook, can send its audit telemetry to an OpenTelemetry collector that your organization operates. The option is available to Claude Enterprise organizations and to direct-provider deployments on Amazon Bedrock, Google Cloud Vertex AI, Microsoft Foundry, or an LLM gateway. The setting `otlp_endpoint` holds the collector's address.

The value is a base URL. It is written in full, begins with `https://`, and does not end in `/v1/traces`. The add-in builds the final paths itself. Given `https://otel-collector.example.com`, it posts spans to `https://otel-collector.example.com/v1/traces` and log records to `https://otel-collector.example.com/v1/logs`.

Plain `http://` is a poor choice because the add-in exports from each user's browser, and browsers block its requests to most `http://` addresses. The user's own machine, such as `localhost`, is allowed by some browsers and blocked by others.

Separately from what browsers block, the add-in rejects an address with any of four faults:

1. **The address is not a valid URL.** A space inside the host name, or directly after it, is enough.
2. **The scheme is neither `https://` nor `http://`.** Writing a host name and port without `https://` causes this, because the browser takes the host name for the scheme.
3. **The address includes a user name or password.** A collector that needs credentials receives them through `otlp_headers`, the setting for authentication headers.
4. **The address leads to the add-in's own server.** Leaving out `https://` can produce this result, and so can a stray space after `https:`.

A missing `https://` can therefore trigger either the second fault or the fourth, and the add-in refuses the address in both cases.